An IT administrator, Yusuf, kept an onboarding guide for developers who used Claude Code. It named console.anthropic.com as the address they would see at login and when visiting the API Console. In mid-January 2026 a new hire asked whether it was normal that Claude Code pointed to platform.claude.com instead.

It was expected. Claude Code 2.1.7 (January 14, 2026) changed the OAuth and API Console URLs from console.anthropic.com to platform.claude.com. OAuth URLs are the addresses used for authorizing a login.

Yusuf replaced the old domain with platform.claude.com in the guide for both purposes. He added a line telling developers to run `claude --version`, since the change applied from release 2.1.7.